A publisher's Microsoft 365 administrator already tags unreleased manuscripts in Microsoft Purview and wants Claude to leave those items alone. Claude Desktop's local Microsoft 365 connector can block content by sensitivity label. She adds the labels to the connector's configuration, and the connector checks an item's label before giving it to Claude or changing it. A listed label blocks the request.

The block applies to:

* **Files**: Word, Excel, PowerPoint, PDF, and MP4 in SharePoint and OneDrive, recognized by extension
* **Email**: Outlook messages and drafts, along with a blocked email's attachments
* **Attachments**: Word, Excel, PowerPoint, or PDF files with their own listed label, even when the email has none

Older `.doc`, `.xls`, and `.ppt` attachments aren't checked for a label of their own. File checks need Claude Desktop 2.37337.1 or later, and email checks need 5.1231.0 or later.